**Q: We're a small firm trying matter workspaces in the regulatory-legal plugin. Do I have to change a setting to stop one client's files from being read while I work on another's?**

No, the separation is the default. The practice-level CLAUDE.md of the regulatory-legal plugin (anthropics/claude-for-legal), which holds your practice profile, has a `Cross-matter context:` flag, and it is `off` by default. The matter-workspace skill states that while the flag is `off`, a skill working in matter A **never reads** files in `matters/B/` for any other matter `B`. It states this rule without exceptions and explains why the flag is there: "This is the confidentiality guarantee the setting exists to provide."